**Q: An agent wrote a report to `/workspace`, its sandbox stopped, and the report vanished. This began when we went back to release 0.16.x of self-hosted Claude Managed Agents on Docker Compose. Is it a bug?**

It's how those releases behave. Releases 0.16.x and earlier don't mount session volumes, the on-disk storage behind `/workspace` on later releases. That has two effects after a rollback. New files, such as your report, last only until the sandbox stops. Files from before the rollback are missing from `/workspace`.

The earlier files aren't gone, because their volumes are still on disk and you can copy the files from them. That recovery works only on Docker Compose. Before upgrading again, copy the volumes of sessions that were archived, deleted, or lost in a restore, since the upgrade deletes them.